Blank version strings and versions that are not available get the same treatment from Anthropic's Compliance API, no matter which endpoint receives them: HTTP 400 with `invalid_request_error`. The fix is to name an available API version in the header that all Compliance API requests are required to carry, `anthropic-version`. In a cURL command, the header argument looks like this:

```bash
-H "anthropic-version: 2026-10-21"
```